# Design note: an onboarding script for EFS customer keys and workspaces

Our service runs customer traffic on Claude Platform, and we are scripting part of onboarding for Enterprise Frontier Safeguards (EFS, in beta) through the Admin API. These are the decisions behind the script.

**Validate customer input first.** The key values arrive from outside our company, and the `ant` CLI interprets something like `@.env` as a file name and sends the file's contents. We therefore allow only letters, digits, `:`, `/`, `.`, `-` and `_`:

```python
import re

def is_safe_key_value(value: str) -> bool:
    return re.fullmatch(r"[A-Za-z0-9:/._-]+", value) is not None
```

**Register without attaching.** The script creates and validates the external key and includes `user_profile_id`, the ID of the customer's user profile. Our Go tooling would spell it `UserProfileID`, as C# does, while Java uses `userProfileId` and PHP uses `userProfileID`. The script halts before the attach step. The key is named later, when the customer's linked workspace is created.

**Create a workspace per customer.** A customer with no linked workspace gets a new one, and any traffic they already have moves into it. A customer who has a linked workspace follows a separate procedure and is outside this script.

**Never recycle.** A workspace's customer can be neither changed nor removed. If we handed a departed customer's workspace and user profile to someone new, the newcomer's safety data would go to the first customer's bucket and key. The script has no reuse path.

**Keep a manual alternative.** An Organization Admin can add the key in the Claude Console instead, through **Add key** under **Encryption keys** on the Data retention page, selecting **Use this key exclusively for one of your customers**. If that checkbox doesn't show, the admin closes the dialog and uses the Admin API.